Reviewing a colleague's prototype, a team lead wants to know what Claude weighs before it sends a question out to Wolfram Alpha. The logs he has been given show only final answers.

The initial response is the place to look. In the Claude Cookbook recipe on using the Wolfram Alpha LLM API as a tool (April 3, 2024; Anthropic Python SDK, model set to `claude-haiku-5-5`), the example runs print Claude's reasoning inside `<thinking>` tags, in a `text` block ahead of the call to the `wolfram_alpha` tool.

That reasoning covered two points. One was why the tool fits: the square root of 1764 is a mathematical calculation, and the Earth–Mars distance is scientific data. The other was whether `search_query`, the tool's single required parameter, could be filled from the user's request. In both runs it could, so Claude made the call. Logging that `text` block gives the lead this view.